Fallback with fast mode is the Claude Platform documentation topic that says what to set for `speed` in a fallback entry, both for server-side fallback and for the SDK middleware. It became relevant on November 30, 2026, when Anthropic removed fast mode (`speed: "fast"`) for Claude Opus 4.8. Anthropic advised that any setup in which fast mode requests can fall back to Claude Opus 4.8 should have that model's fallback entry checked.